Rohlik Group, described in Anthropic's Duvo case study as Europe's leading online grocer with more than €1.5 billion in revenue, tracks thousands of commodity-linked SKUs (stock-keeping units) across five markets. Before Duvo, this tracking happened quarterly at best and often not at all. Duvo's Claude-based agents brought continuous price monitoring and automated supplier outreach across 120+ SKUs and 15+ suppliers, which produced €1.45M in annualized savings in the first week.